**Can we sign in to Claude with our company Google accounts, or is that Enterprise-only?**

It isn't limited to Enterprise. Claude can use Google Workspace as its identity provider, meaning the service that confirms who your users are, for both single sign-on (SSO) and automated user provisioning. This works for Team plans, Enterprise plans, and Console organizations. A Console organization has one extra condition: it must have a parent organization.

The provisioning method does depend on what you have. SCIM provisioning from Google Workspace is offered only on Enterprise plans and eligible Console organizations, while Team plans can use JIT provisioning instead.